# Decision guide: tools, turns and model for a Claude Agent SDK agent

Before calling `query()` in the TypeScript Claude Agent SDK, settle three questions. Each one maps to an option. The values below are those given with the SDK's Hello World demo.

## What must the agent be able to do?

The `allowedTools` option is an array of tool names that the agent can use. Start from the task and pick from the matching group.

| The task involves | Tools in that group include |
|---|---|
| Working with files | `Read`, `Write`, `Edit`, `MultiEdit`, `NotebookEdit` |
| Searching | `Glob`, `Grep`, `WebSearch` |
| Execution | `Bash`, `Task` |
| Utility work | `TodoWrite`, `WebFetch`, `BashOutput`, `KillBash` |
| Planning | `ExitPlanMode` |

An agent that looks through a project and edits what it finds might get `Read`, `Glob`, `Grep` and `Edit`.

## How long may the conversation run?

`maxTurns` caps the number of conversation turns. The Hello World demo gives 100 as the default. Set a different number when that ceiling does not suit the job.

## Which Claude model should it use?

The `model` option makes this choice and accepts `"sonnet"`, `"opus"`, `"haiku"` or `"inherit"`.

## The three choices together

```typescript
options: {
  allowedTools: ["Read", "Glob", "Grep", "Edit"],
  maxTurns: 20,
  model: "haiku"
}
```

## If the tool list turns out too narrow

Permission errors on file operations are a reason to revisit the first question. Make sure `allowedTools` contains everything the agent needs. Check your hooks configuration at the same time, since hooks are functions that intercept tool use and can block a call.